Daniel, a corporate strategist, is preparing a briefing on one privately held firm. His outline has headings for funding, backers, rivals, revenue and recent news, and he wants to see whether a Claude plugin has tools with matching names.

The CB Insights plugin for Claude lists 12 tools that start with get_company_ on its Claude marketplace page:

```
get_company_acquisitions
get_company_competitors
get_company_exits
get_company_funding
get_company_investments
get_company_investors
get_company_markets
get_company_news
get_company_outlook
get_company_profile
get_company_relationships
get_company_revenue
```

Going by name, five of them correspond to Daniel's headings: get_company_funding, get_company_investors, get_company_competitors, get_company_revenue and get_company_news. Two names look alike and are separate tools, get_company_investments and get_company_investors. The other names in the group cover acquisitions, exits, markets, outlook, profile and relationships. These 12 are part of the plugin's 15 listed tools.